**So the idea of Gemini MCP is that Claude analyzes the market and my portfolio together, but I stay the one in charge. Have I got that right?**

Yes, that matches how the plugin is presented. Its listing in the Claude plugin marketplace calls Gemini MCP a "safe, transparent bridge" that lets AI assistants reason over both the market and your portfolio while keeping you "firmly in control." The market side comes from the Gemini exchange's public data, such as prices and order books, and the portfolio side comes from your own balances, positions, orders and trades. Those safety descriptions are the listing's own wording. They rest on read-only access and on the statement that the server never stores credentials or moves funds.